**How Claude participates**

**How Claude participates** is a Claude Tag setting that every Slack channel has, and it controls when Claude replies to that channel's messages. It offers four options:

- **Only when @-mentioned**
- **Respond automatically**, which is the default
- **Always awake**
- **Start a thread session for every top-level message**

A channel whose setting nobody has changed uses **Respond automatically**.